Direct billing by Anthropic is an eligibility condition for Linked billing, the Claude Platform beta (on the Claude API) in which a product's customers pay for its Claude usage through their own Claude organizations. The condition applies to the developer's organization: it has to pay Anthropic itself for API usage, and both prepaid credits and invoiced billing count. A developer organization that is billed through a cloud marketplace is excluded and can't charge customers this way.